A team that wants Claude to respond to an incident, investigate one, check on-call schedules and escalations, or write the runbooks, skills, plugins and architecture docs that feed incident.io investigations can find all of that work covered by one listing in the Claude plugin marketplace on claude.com. That listing is the incident.io plugin, and its stated aim is to make the agent fluent in incident.io.